The `refresh` block is the optional part of an `mcp_oauth` credential, the Claude Managed Agents (beta) vault credential type for OAuth 2.0 MCP servers. Supplying it makes Anthropic renew the access token on your behalf upon expiry. It sits in `auth` beside `type`, `mcp_server_url`, `access_token` and the `expires_at` timestamp, as this Python SDK dictionary shows:

```python
auth={
    "type": "mcp_oauth",
    "mcp_server_url": "https://mcp.slack.com/mcp",
    "access_token": "xoxp-...",
    "expires_at": "2099-12-31T23:59:59Z",
    "refresh": {
        "token_endpoint": "https://slack.com/api/oauth.v2.user.access",
        "client_id": "1234567890.0987654321",
        "scope": "channels:read chat:write",
        "refresh_token": "xoxe-1-...",
        "token_endpoint_auth": {
            "type": "client_secret_post",
            "client_secret": "abc123...",
        },
    },
}
```